**`404` on the tag key listing: three causes**

A `404` error from listing your tag keys means that the project tags endpoints of the Claude Admin API (beta) aren't available to the request. This listing is the test to run when every project tags request returns `404`, and it must use the same Admin API key and headers as the failing calls. The causes to check:

* The beta header `ce-project-tags-2026-10-09` isn't being sent.
* The Admin API key is for a parent organization. Switch to a key from the organization that holds the projects.
* Your organization has no access to project tags.